A contractor named Wen is building a form that lets several client companies change what their staff may do in their Anthropic organizations. She needs a dropdown of choices and wonders whether one list can serve every client.

Her form calls the Claude API's Update User endpoint, `POST /v1/organizations/users/{user_id}`. Its `role` body parameter holds the User's new role, and five values are possible: `"billing"`, `"claude_code_user"`, `"developer"`, `"managed"` and `"user"`. A request body looks like this:

```json
{"role": "developer"}
```

One list will not do, because the accepted values depend on the organization type. Clients with Console or API organizations get `user`, `developer`, `billing` and `claude_code_user`; `admin` cannot be assigned through the API. Claude Enterprise clients get `user` and `managed`, and a change to `managed` requires the `write:rbac_groups` scope in addition to `write:members`. Wen builds two dropdowns.